**The agent's output files landed in my git checkout, where I happened to launch `ant beta:worker poll`. Why there, and what other defaults should I know?**

You most likely left off `--workdir`. For this self-hosted Claude Managed Agents worker, `--workdir` names the directory that tools operate in and that tool calls are sandboxed to, and its default is `.`, the current directory. Launching from your checkout therefore made the checkout the agent's working area. Set the flag explicitly:

```sh
ant beta:worker poll --environment-id env_... --workdir /workspace
```

The other default to note is `--max-idle`, which is `60s`. The command accepts `--log-format` too. Run `ant beta:worker poll --help` for the descriptions of both flags.